Anthropic's growth-pulse skill, in the small-business plugin, tells Claude to avoid marketing vocabulary the owner doesn't use. Its readers are owner-operators, often the entire marketing department, and funnel-speak makes the growth report feel written for someone else. The skill's gotchas file swaps "Top-of-funnel velocity improved while MQL-to-SQL conversion degraded" for "More new leads came in than last month, but fewer of them turned into real opportunities."